**How to run Claude Code cost governance on Google Cloud as a loop**

The claude.com article "Manage costs and demonstrate ROI for Claude Code on Google Cloud" (October 27, 2026) gives platform teams three levers. Control sets guardrails on usage, track shows where spend is happening, and prove identifies the value that the spent tokens produce. The article treats control → track → prove as a continuous loop, and a platform engineer can follow it in four steps.

1. **Begin with reasonable defaults.** The article's examples are an org-wide spend cap, a default model, and a model allowlist. Model settings affect cost because each model has its own price per token.
2. **Collect usage data.** Once enabled, Claude Code's OpenTelemetry (OTel) export reports sessions, active time, lines of code, commits, pull requests, tokens and cost, broken down by user, team, and model.
3. **Refine the defaults.** As usage data comes in, adjust the starting settings by role and by team.
4. **Correlate and report.** Track actual use and tie the metrics to the value the organization is getting from Claude Code. The results can then go to the stakeholders who need to analyze the return on investment (ROI) and business impact of using the tool.

One caution applies to step 4. Claude Code's PR metric counts the pull requests it creates, not the ones that eventually merge, so the article advises correlating telemetry with GitHub or GitLab and the ticket tracker.

Because the process is a loop, step 4 does not end it. What the team learns from tracking and reporting informs the next adjustment to governance and settings.